The "Language" section in the Claude web and desktop apps applies a new choice automatically. Once a user selects a preferred display language there, the interface updates to that language on its own. The section is reached by clicking the profile icon in the lower left corner of the app.